Adoption of Claude in HubSpot's marketing and customer success teams spread once one person had done the setup work for others. In the account of Kipp Bodnar, HubSpot's Chief Marketing Officer, someone would find the right context and write strong instructions, and the result then got used and adopted, also covering tangential use cases that other teams needed. The feature holding that context and those instructions was Claude projects, which HubSpot's case study calls the catalyst for adoption.